An office manager has three jobs on one afternoon: draft a brand-new staff handbook, fix a clause in last year's lease, and pull the text out of a supplier's proposal. All three are Word files, yet Anthropic's docx skill handles each differently. It starts from the fact that a `.docx` is a ZIP archive of XML files. The handbook, being new, is created with a script that uses the `docx` npm package, also called docx-js. The lease cannot be handled that way, because docx-js cannot open existing files; it is unpacked, its `word/document.xml` is edited, and the folder is zipped again. The proposal only needs reading, which pandoc does by converting it to Markdown:

```bash
pandoc -t markdown file.docx
```